**Is the plugin marketplace setting in Claude Desktop still a beta?**

Tomás runs IT for a design agency and prefers to deploy only settings that have left beta. His notes from an earlier review listed Claude Desktop's setting for approved plugin sources as one to postpone, so he has been emailing designers a list of sources instead.

The setting is the managed configuration key `allowedPluginMarketplaces`, and his notes are out of date. Claude Desktop v1.40609.0, released on 2026-08-27, removed the Beta marking from `allowedPluginMarketplaces`. Tomás can take it off his postponed list and add it to the agency's managed configuration.

The change concerned that key specifically. The same release introduced `sshHostAllowlist`, the SSH host allowlist, and that new key did carry a Beta label.